Wen runs a customer-support agent built on the Claude Agent SDK for Python. His stack already includes Redis, and he has been pasting conversation logs into it with a small script after each run.

The SDK repository offers a reference adapter for this job. `redis_session_store.py` defines `RedisSessionStore`, an implementation of the `SessionStore` protocol that mirrors session transcripts to a backend. It is built on the `redis.asyncio` client from `redis-py`.

The adapter lives in the repository's `examples/` folder, not in `src/`, which keeps heavyweight optional dependencies out of the SDK package. Wen therefore installs the Redis client next to the SDK himself:

```bash
pip install claude-agent-sdk redis
```

He then copies `redis_session_store.py` into his project and validates the copy with `run_session_store_conformance` from `claude_agent_sdk.testing`. The adapter is reference code and is not maintained as production code.